A list of a site's technical issues and the URLs they affect is something its owner can request from within Claude. The process involves running a crawl of the site, whose progress can be tracked along the way. This capability, plus PageSpeed performance audits, is described as site audits in the Claude marketplace listing for the Ubersuggest plugin.